Holding on to an old refresh token after a newer one has taken its place leads to a failed refresh in Sign in with Claude, a beta service. The app's response is to consider the user signed out and direct them to a new sign-in that includes offline access, which lets the app keep its access. That sign-in ends the user's tokens on other devices, so apps with per-device tokens let the user begin it. The error that triggers this handling for a replaced token is `invalid_grant`.